**Q: I run the network for our self-hosted agent sandbox. Which agent traffic will my egress rules never touch?**

Two kinds. With a Claude Managed Agents (beta) self-hosted sandbox, your firewall does the job that network limits do for a cloud environment, so set equivalent limits there on the sandbox's traffic. It does not cover these:

- **MCP servers.** Your firewall does not limit the MCP servers an agent declares. Review them, along with any that your application sets for a session.
- **Web tools.** `web_search` and `web_fetch` run on Anthropic's servers, so your firewall does not limit them. Restrict each one with its domain list, `allowed_domains` (`allowedDomains` in Java and PHP, `AllowedDomains` in C# and Go).